Getting rid of a widget Claude made for your iPhone or iPad can take more with it: a scheduled task named in the alert goes too, along with its past runs, and the chats from those runs can also be deleted. Deleting the artifact from another place means you should delete the task yourself under Scheduled. The standard route for these custom widgets (a Claude for iOS beta on Pro, Max, and Ultra) is to open the widget in Artifacts, tap the "···" menu, and choose "Delete."